A graduate student with no budget wants to see whether commodity prices inside Claude would help her thesis on fuel costs. She is reluctant to register for yet another service before she knows that it is useful.

She can try the OilPriceAPI plugin from the Claude marketplace without registering for a key. Its listing says that it "Works instantly in demo mode (no API key) with a limited commodity set." An API key is a credential that identifies a user to a service, and demo mode skips it at the cost of coverage: only some commodities are available. If the ones she needs are missing, the next step is to get an API key from oilpriceapi.com. According to the listing, that key is free and "unlocks everything."